A history teacher has found a playlist of recorded lectures on YouTube and wants the spoken content as text, so that she can pull passages into her lesson notes. She has no budget for a transcription tool and does not want to set up an API key just to get words out of a video.

YouTube Transcriber, a plugin listed in the Claude marketplace, is aimed at this job. It transcribes YouTube videos and playlists, so it covers her whole lecture series as well as a single clip. The method is browser-based caption extraction: the text comes from the captions, taken through the browser. Its listing describes the plugin as free, with no API key needed.

To get it, she opens the listing at claude.com/marketplace/plugins/youtube-transcriber and uses the "Add to Claude" button, which opens in a new tab.